**Q: I'm about to send `{"role": "workspace_developer"}` to change a member's role in a Claude workspace. Is `role` the right field name?**

The field is named `workspace_role`, not `role`. In the Claude API's Update Workspace Member endpoint, a beta organization endpoint, the request body carries `workspace_role`, which has the type `BetaWorkspaceRole` and holds the new workspace role for the User. Your body should therefore read:

```json
{
  "workspace_role": "workspace_developer"
}
```

Send that JSON with a POST to `/v1/organizations/workspaces/{workspace_id}/members/{user_id}`. The Workspace and the User are identified by the `workspace_id` and `user_id` path parameters, so the body's job is to state which role the User should have from now on.